**I keep hearing about Claude Cowork. Is it basically Claude Code for people who don't write software?**

That comparison is close to how Anthropic frames it. Claude Code is the agentic harness for developers, and Claude Cowork is the product surface where the same kind of agentic work happens for knowledge work, meaning Claude plans and carries out the steps toward an outcome that the user describes.

Cowork runs on the desktop and reaches work where it is already kept. That covers three places: local files and folders, connected cloud apps such as Slack and Google Drive, and the browser, which it uses through Claude in Chrome.